To call the skill for The Despatch Company's Voila API directly in Claude, a user types `/voila-api`. The command is optional, since asking Claude a question about any Voila API operation is the other way to use it. Both routes depend on first installing the plugin that provides them, the Voila API plugin from the Claude plugin marketplace.